A production clerk sees one work order on three lines of an output sheet and cannot decide whether to report three repeated entries or two.

The `daily-production-report` skill in Anthropic's Claude for Manufacturing plugin treats a duplicate key as mismatch class 8, which counts among the exceptions or problems. It is counted by the rows that collide at the tab's grain, meaning the level of detail at which the tab records a row, and the count comes from the query. The skill's example is WO-88201, which has three rows. Two of them, 509 and 480, are both on 07:00 and collide. The 95 on the 23:00 shift is its own shift and is not part of the collision. Claude is told to state both numbers, so the report gives three rows in total and two that collide.